Claude Opus 5.6 serves as the starting model for most workloads on Claude Platform. Anthropic built it for long-running agentic coding and for knowledge work, and a representative case is a coding agent that keeps working autonomously for several hours. Requests on the Claude API select it with the ID `claude-opus-5-6`. The guidance says "most workloads" rather than all of them, so it marks where to begin choosing a model.